**Removing a member and artifact access**

Removal from a Claude organization on a Team or Enterprise plan takes away the person's access to artifacts at the same moment. This applies when the removal is made through the organization's identity provider as well. Artifacts are items such as the decks, designs, and docs that users create with Claude.